While moving a Claude Desktop settings job to a new build server, a release engineer got "not found" responses and assumed the web address had changed. She expected any key problem to show up as an authentication failure.

On the Admin API endpoint for the Enterprise Admin Console configuration, key problems split across two statuses. A missing `x-api-key` header or a malformed key returns `404`. A key that is unknown, deleted, disabled, or expired returns `401`.

So she checks that `ANTHROPIC_ADMIN_KEY` holds the complete key on the new server and that the header is sent:

```bash
curl -sS --fail-with-body https://api.anthropic.com/v1/organizations/desktop_config \
  -H "x-api-key: $ANTHROPIC_ADMIN_KEY" \
  -H "anthropic-version: 2023-06-01"
```

(`--fail-with-body` needs curl 7.76 or later.) If `404` persists, the key may come from another organization, or no configuration has been saved yet.